A command-line interface (CLI) integration connects an AI agent to a system by letting the agent run a command-line tool in a shell. Anthropic describes it as fast and lightweight, leaning on existing tooling and providing a common layer that is thin. It works well in local environments and sandboxed containers, wherever a filesystem and a shell exist. CLIs hit hard limits on mobile, web or cloud-hosted platforms that expose no container, and auth depends on the CLI's own mechanism, usually a credential file on disk.